Samir added a 10-second `preStop` hook to the Kubernetes pods running his company's Claude apps gateway. Since then, developers' Claude Code streams get cut during rolling restarts, although he changed nothing in the gateway itself.

Gateway v2.1.274 and later lets open requests finish within a drain window after `SIGTERM`, 25 seconds by default. The orchestrator's grace period, the time it allows before killing the container, defaults to 30 seconds on both Kubernetes and Amazon ECS. It must stay at least 5 seconds longer than the drain window, or the orchestrator kills the gateway before the drain finishes.

On Kubernetes the grace period starts counting before the `preStop` hook runs, so the hook's duration has to be added. Samir needs 25 + 5 + 10 = 40 seconds and sets `terminationGracePeriodSeconds` to 40. The equivalent setting on Amazon ECS is `stopTimeout`.